ZDR, short for zero data retention, is not available for workflow runs in Claude Managed Agents (beta), with a single exception: self-hosted Managed Agents under Legacy ZDR. A workflow run is the execution of an agent-written program that runs many agents. Sessions in Managed Agents are stateful resources, and a session's transcript persists until you delete it.